**Decision guide: matching a LinkedIn advertising task to the Markifact plugin**

An advertiser who is considering LinkedIn Ads by Markifact, a plugin in the Claude marketplace, can check a task against what the plugin's listing claims. The plugin is for creating, managing and reporting on LinkedIn Ads in Claude, and the listing credits the individual capabilities to a component named Markifact's LinkedIn Ads MCP.

**Does the task call for a new ad?** The listing names image, video and document ads as the formats that the MCP builds. A task in one of those three formats falls within the described scope.

**Is a campaign or a form needed?** Both are covered. The listing says that the MCP builds campaigns and also builds lead gen forms.

**Does spending or audience need adjusting?** Budgets, bids and targeting are the three things that the listing says the MCP manages.

**How should a report be broken down?** According to the listing, reports come by job title and by company.

**Will someone be available to approve changes?** The listing states that every change waits for the user's approval. That holds whether the MCP is building a document ad, setting up a lead gen form or altering a bid. An advertiser who plans to use LinkedIn Ads by Markifact should therefore expect to approve each change that the plugin makes to their LinkedIn Ads.